A veterinary clinic's scheduling software is maintained in PHP and Python. The team wants Claude to queue many checks, run only a few simultaneously, and survive a check that fails.

The fan-out step in Claude Platform's orchestration mode example does this with two limits. `MAX_TOTAL_SUBTASKS` bounds how many prompts one call to the Workflow tool accepts; in Python the list is sliced with `all_subtasks[:MAX_TOTAL_SUBTASKS]`. `MAX_CONCURRENT`, set to 10, bounds how many subagents are in flight. The PHP port ignores that second constant and runs subagents sequentially.

Each prompt passes through the journal, a local file of earlier results:

```python
return journaled(prompt, lambda: run_subagent(model, prompt))
```

That line sits in a `try` block. When a subagent fails, its result becomes an error string and the other subtasks proceed. One request can spawn many subagent conversations, so token usage multiplies.